An operations engineer at a retailer sets `ANTHROPIC_MODEL` in a workflow's `env:` to change which model scans the code on Amazon Bedrock, and the setting has no effect.

The Claude Security plugin's GitHub Action does not read `ANTHROPIC_MODEL` from `env:`. The model comes from the `model` input, which takes an alias or a full name. On a cloud provider, it needs the full name, or an alias whose full name `default_opus_model` or `default_sonnet_model` gives:

```yaml
        with:
          use_bedrock: "true"
          model: opus
          default_sonnet_model: us.anthropic.claude-sonnet-5
          default_opus_model: us.anthropic.claude-opus-4-8
```

Here the alias `opus` resolves to `us.anthropic.claude-opus-4-8`. Two more rules apply. The chosen model must support Claude Code's auto mode, and the value of `model` should be built only from text that people with write access choose.